# Who to ask when PR Steward is blocked

Several comments from PR Steward, Claude Code's watcher for GitHub pull requests, describe problems that need a particular role. This guide matches each comment to the right person.

**Go to an Owner or a Claude Ship admin of the Claude organization for these:**

- `PR Steward hasn't started: billing for PR Steward isn't set up`. They pick a repository where PR Steward is on and change its **Steward** setting to another option than **Off**. Changing it back straight away is fine.
- `this repository has PR Steward enabled in more than one Claude workspace`. The Owners or Claude Ship admins keep the repository in a single Claude organization and remove it from the rest.
- `your organization's PR Steward settings no longer cover it`. One of them turned off PR Steward, or removed the repository or the author. Once the settings are changed back, add the `claude-pr-steward-watching` label or comment `@claude steward`.

**Go to an Owner when the choice of environment is the problem.** If the comment says `your Claude organization hasn't picked where it runs yet`, the Owner selects an environment. If it says `it can't use the environment that your Claude organization picked for it`, the Owner selects another one. Comment `@claude steward` afterward in both cases.

**Go to someone who can edit the environment** when the comment begins `Claude PR Steward couldn't start on this pull request because the setup script`. They fix the script, and then you start PR Steward again.

**Go to whoever runs your self-hosted environment** when the comment says that the runners need Claude Code 2.1.317 or newer. After they update the runners, comment `@claude steward`.